**Allow dangerously skip permissions** is a toggle in the Claude Code VS Code extension's settings that unlocks Bypass permissions (`bypassPermissions`), a mode that runs nearly everything without asking and is meant for isolated containers and VMs only. While the toggle is off, the mode indicator doesn't list Bypass permissions, and a `bypassPermissions` value in `claudeCode.initialPermissionMode` or `permissions.defaultMode` starts the conversation in Manual instead. Auto has a similar fallback: wherever the choice of Auto comes from, the conversation starts in Manual when auto mode isn't available.